# Code review: passing keys to `ant` from a secret manager

A teammate's script reads a key from a secret manager and then calls `ant`, the Claude Platform CLI:

```sh
export ANTHROPIC_API_KEY="$(op read op://vault/anthropic/api-key)"
ant models list
```

**Comment 1: the export is unnecessary.** The `--api-key-stdin` flag makes `ant` read the API key from standard input, so the key never enters the environment:

```sh
op read op://vault/anthropic/api-key | ant --api-key-stdin models list
```

**Comment 2: the planned AWS variant needs a different flag.** For Claude Platform on AWS, an API key generated in the AWS Console can replace AWS credentials. That key goes in `ANTHROPIC_AWS_API_KEY` or is piped to `--aws-api-key-stdin`. It works only in the region where it was generated, so the region has to match. For a key generated in `us-east-1`:

```sh
export AWS_REGION=us-east-1
export ANTHROPIC_AWS_WORKSPACE_ID=wrkspc_...
op read op://vault/aws/api-key | ant --aws-api-key-stdin models list
```

**Comment 3: the planned Foundry variant has two such flags.** For Claude in Microsoft Foundry, `--foundry-api-key-stdin` reads the Foundry API key and `--foundry-auth-token-stdin` reads the access token. Piping also settles a conflict: if a key and a token are both set, `ant` uses the piped one. If both arrive through environment variables, `ant` uses the token, matching Claude Code, and prints a note. A script that must use the Foundry key on a machine that also exports a token should pipe the key.